**Q: Our device study is using Anthropic's clinical trial protocol skill. I figured a malfunction just goes to the sponsor within 24 hours like any other event of special interest. Is that all?**

There is more for malfunctions. The skill's general rule is that all events of special interest, the intervention-specific events requiring special monitoring, are reported to the sponsor within 24 hours and managed by protocol-specific algorithms. Device malfunctions carry an added requirement: they are reported immediately, and to both the sponsor and the manufacturer. The device may also have to be returned for analysis.

For any event of special interest, the site documents a detailed description, the management and the outcome.